An email client suggests one-line subject headers, and its developer switched off the model's reasoning on Claude Opus 5 with `thinking: {type: "disabled"}`, set a small output cap, and read the answer from `content[0].text`. All three choices need attention on Claude Fable 5.2.

Adaptive thinking, where the model decides when and how much to think, is always on for Claude Fable 5.2. Sending `thinking: {type: "disabled"}` returns a 400 error at any effort level, so the field has to go. Token spend is controlled through the effort parameter: choose a lower level than the default of `high`.

Revisit `max_tokens` next, because it covers thinking plus response text, and the old cap was sized for the subject line alone. Finally, select content blocks by `type`. The `thinking` blocks come first, so reading by position can land on the wrong block.